A `<system-reminder>` text block, placed in the user turn, is a fallback for Claude API agents that need to change instructions mid-session. It applies to models that do not support mid-conversation `{"role": "system", ...}` messages in `messages[]`. Using it avoids an edit to the system prompt, which would invalidate the prompt cache. Where the model does support such system messages, appending one is the first choice.